# The What-to-Expect Memo in the prospect-intake skill

Anthropic's Claude for Financial Advisors plugin, a set of workflows for Claude Cowork, includes a skill called prospect-intake that turns a prospect's account files into three documents. The third, labeled output C, is the What-to-Expect Memo. It is written from the template `templates/what-to-expect-template.md`, is addressed to the prospect, and is meant to be brief and friendly.

The memo has three sections. What We Received lists the files and accounts that were reviewed. What Happens Next explains that the full proposal is now being prepared from the intake. The last section, titled "Who You'll Hear From, and When", depends on facts that only the advisor can supply, so the skill directs Claude to ask for the actual next point of contact and timeline before finalizing it. Claude is told never to invent a turnaround time or a name, and never to promise a specific outcome.

The memo announces a proposal that the skill itself does not write. A proposed allocation, a fee schedule, expected-outcomes modeling, transition/ACAT paperwork, performance projections and return assumptions are all out of scope. The firm's analyst team builds the full proposal as a separate next step, working from the internal Analyst Handoff, which is output B.

Delivery by email is Step 6, and it is optional. If email is connected, Claude is to offer to send the version of the memo that has been through /compliance, the plugin's review for prospect-facing documents. The advisor sees the full draft, subject and body, and the message goes out only after explicit approval. It is never sent automatically, and the pre-compliance draft is never sent. When email isn't connected, or the advisor would rather send it personally, Claude hands back `what-to-expect-compliance-redraft.md`.